**Q: We already use roaming profiles on our non-persistent Windows virtual desktops, so Claude Desktop's data should follow each user automatically. Or am I missing something?**

You are missing one piece. Roaming profiles exclude `%LOCALAPPDATA%` by default, and Claude Desktop needs folders in that location to persist. Add a profile container or another tool that persists `%LOCALAPPDATA%`, and confirm that it keeps all three of these folders:

```text
%LOCALAPPDATA%\Claude-Data
%LOCALAPPDATA%\Claude-3p
%LOCALAPPDATA%\Packages\Claude_pzs8sxrjxfjjc
```

FSLogix users should check what FSLogix keeps instead of assuming that the folders are covered. When these folders aren't persisted, users lose Claude Desktop's data every time they sign in to Windows.